**The state of a telemetry destination in the Anthropic Terraform provider**

The Anthropic Terraform provider, which is in public beta, manages an Anthropic organization and its Claude Managed Agents resources as code. One of its resources, `anthropic_beta_telemetry_destination`, represents an OpenTelemetry destination: an OTLP/HTTP endpoint, the request headers sent with each delivery, what the exported spans contain, and the workspaces covered. A workspace's spans go to every enabled destination that covers it, so whether a destination is enabled decides whether it gets data.

That condition is reported in the `state` attribute. It is read-only, and it holds two nested attributes that are also read-only, `enabled` and `disabled`. Together they show whether the destination receives deliveries.

The `disabled` branch goes one level deeper. Its `reason` attribute, addressed as `state.disabled.reason`, records who turned the destination off, a caller or the API. When the API was responsible, the attribute also says why. Four read-only attributes are nested beneath it:

- `caller`
- `invalid_address`
- `redirect`
- `sustained_failure`

The full tree therefore looks like a short outline: `state` contains `enabled` and `disabled`, `disabled` contains `reason`, and `reason` contains the four attributes above.

Terraform does not change `state`. After the API disables a destination, the Console or the API can enable it again. Running `terraform apply -replace` also produces an enabled destination, but it deletes the old one first, so export stops if the API refuses the new one.